**Q: My MCP server's option values are internal codes, but I'd love users to see friendly names while selecting more than one during elicitation. How do I describe that?**

SEP-1330, the Final MCP proposal created 2025-08-11, defines the TypeScript type `TitledMultiSelectEnumSchema` for this:

```typescript
export type TitledMultiSelectEnumSchema = {
  type: "array";
  title?: string;
  description?: string;
  minItems?: number;
  maxItems?: number;
  items: {
    oneOf: Array<{
      const: string;
      title: string;
    }>;
  };
};
```

In each entry, `const` is the enum value and `title` is its display name. The proposal is inconsistent on one keyword: this type puts `oneOf` inside `items`, while its JSON example of a titled multi-select uses `anyOf` there. Because SEP-1330 is kept as a historical record, the current MCP specification decides which form is required.